**Q: Before I try it: what has to be true of my setup for the `claude-api` skill's ZDR subcommand to be there?**

The subcommand is `/claude-api customer-zdr-eligibility`. It writes code that checks which of your end customers are eligible for zero data retention (ZDR). It needs the latest version of Claude Code, and three situations make it unavailable:

- Telemetry is turned off.
- Claude Code is running through a cloud platform.
- Claude Code is running through a Claude apps gateway.

Any one of the three is enough to rule it out, even on the newest release. The subcommand is part of the Messages API side of the `claude-api` skill, the open-source Agent Skill that supplies Claude with Claude API reference material.